# Design note: a support service that opens Managed Agents sessions

**Goal.** Each order inquiry gets its own session in Claude Managed Agents, which is in beta on the Claude API. The service calls the HTTP endpoint directly.

**Endpoint and headers.** Requests are POSTs to `https://api.anthropic.com/v1/sessions`. Four headers are set once in the HTTP client:

```
Content-Type: application/json
anthropic-version: 2026-10-21
anthropic-beta: managed-agents-2026-04-01
Authorization: Bearer $ANTHROPIC_API_KEY
```

This host and API-key bearer token are for the Claude API itself. Claude Platform on AWS and Google Cloud use different hosts and credentials.

**Body.** The agent and environment IDs are configuration. The title and the customer's first message vary per inquiry, and the message goes inside `initial_events`, so it is delivered with the creation call:

```json
{
  "agent": "agent_011CZkYpogX7uDKUyvBTophP",
  "environment_id": "env_011CZkZ9X2dpNyB7HsEFoRfW",
  "title": "Order #1234 inquiry",
  "initial_events": [
    {
      "type": "user.message",
      "content": [{"type": "text", "text": "Where is my order #1234?"}]
    }
  ]
}
```

**What we log from the response.** The tool configuration is found in `agent.tools`. In the sample response for this request, the toolset entry is `{"type": "agent_toolset_20260401", "configs": [], "default_config": {"enabled": true, "permission_policy": {"type": "always_ask"}}}`, and we record its policy type. For each item in `agent.skills` we store `skill_id`, `version` and `type`. A `type` of `"anthropic"` marks an Anthropic-managed skill such as `xlsx`, and `"custom"` marks a user-created one with a `skill_` ID.

**Schema decision.** The `deployment_id` column is nullable. That optional response field holds an ID only for sessions created from a deployment reference and is null for all others.